Getting strong coding results without wasting tokens depends on both product design and model settings. A team building a coding product can ask its users for fewer interactions and offer autonomous features, an auto mode being one example. On the settings side, the recommended effort levels are `high` or `xhigh`, where effort is the parameter that tunes intelligence against token spend. Together these choices are Anthropic's recommendation for maximizing performance and token efficiency at once when the product runs on Claude Opus 4.8.